Picsart Media Studio, a plugin for creating, editing, and rendering videos and images in Claude, shows its tools by name on its marketplace listing. The following six are among them, and each starts with the prefix `picsart_media_`:

```
picsart_media_analyze_audio
picsart_media_describe_video
picsart_media_describe_scene_template
picsart_media_contact_sheet
picsart_media_diff_layouts
picsart_media_layout_lint
```

Two of these names contain "describe," and two refer to layouts.